**Scope of the Claude API's browser toolset checks**

The Claude API's validation for the browser use tool (`browser_toolset_20260801`) covers three things: the toolset entry in `tools`, every `tool_use` block in which Claude called a member tool such as `navigate`, and every `tool_result` block answering such a call. It reads the entire conversation, including earlier turns, and it runs before Claude does. One malformed block anywhere in that history produces an `invalid_request_error`.